**New to async C# here. Why does the pagination example for the Claude API say `await foreach` and not just `foreach`?**

Because of what `Paginate` hands back. In the Anthropic C# SDK, `page.Paginate()` returns an `IAsyncEnumerable`, .NET's type for a sequence that is read asynchronously, and `await foreach` is how you loop over one. The sequence fetches further pages as the loop needs them, so you end up seeing all results across all pages.

```csharp
using System;

var page = await client.Messages.Batches.List(parameters);
await foreach (var item in page.Paginate())
{
    Console.WriteLine(item);
}
```

In this snippet, `client` is an `AnthropicClient` and `parameters` holds the parameters of the list request. Note the two awaits: one on `List` to get the first page, and one on the loop.